With the load balancer running, Callum nearly posts its long `*.elb.amazonaws.com` address in team chat as the place to sign in for Claude Code. The name does resolve from inside the network, so it looks usable.

For Claude apps gateway, the private HTTPS endpoint behind that internal Application Load Balancer (ALB), the AWS-generated name is the wrong choice. On an internal ALB it resolves to private addresses, but it can't carry Callum's ACM certificate. Developers need a privately resolvable hostname of his own. Following Anthropic's worked AWS example, which is not a supported production deployment, he aliases the gateway's internal DNS name to the ALB in a Route 53 private hosted zone and sets `listen.public_url` in `gateway.yaml` to that hostname:

```yaml
listen:
  host: 0.0.0.0
  port: 8080
  public_url: https://claude-gateway.internal.example.com
  trusted_proxies: [<your-alb-subnet-cidrs>]
```

On ECS Fargate, a changed `public_url` also requires a rebuilt image and a redeploy.